**Where to find the finished deck and model**

Someone looking for the results of Anthropic's pitch-deck agent should check two paths: `./out/model.xlsx` holds the model, and `./out/pitch-<target>.pptx` holds the deck, with the target's name standing in for `<target>`. Those artifacts arrive by way of `xlsx-author` and `pptx-author`. The agent that leaves them there is the Pitch Agent managed-agent template, published in the GitHub repository anthropics/financial-services.